Tomas reports a crash to Anthropic, but no report from his fleet ever arrived, though he disabled nothing. His company manages its own encryption keys and configures Claude Desktop on third-party (3P) through the Enterprise Admin Console.

In Claude Desktop 20.3155.0 or later, a console-configured app holds essential telemetry reports on the device until a user signs in and Anthropic tells it the organization's data terms. It deletes them unsent if the organization:

* is HIPAA-ready
* has zero data retention or a non-default retention period for data that Anthropic stores (console retention periods for on-device chats, tasks, and Code sessions don't count)
* manages its encryption keys, or is approved to add them
* stores data outside the US

One exception exists: a report about a failed start before the app first reads the terms. For help, Tomas collects application logs and sends them to Anthropic.